To find out which workspaces have been archived, look in the Claude Compliance API activity feed, where each archiving entry gives the archived workspace's tagged ID in `workspace_id`. The type to filter on is `platform_workspace_archived`. Because a page can hold fewer than `limit` results while `has_more` is still `true`, keep paging until `has_more` is `false`.

```
GET /v1/compliance/activities?activity_types[]=platform_workspace_archived
```